A weekly report of IP portfolio deadlines comes from ip-renewal-watcher, the scheduled agent in Claude for Legal's ip-legal plugin, while deadlines and renewals can also be tracked with the command `/ip-legal:portfolio`. Open source license compliance is checked by `/ip-legal:oss-review`. Assignment, license and warranty clauses are reviewed by `/ip-legal:ip-clause-review`. Anthropic publishes the plugin in anthropics/claude-for-legal, where results are drafts that a lawyer must review.